Treating a streamed Claude reply as one long string leads to faulty error recovery. A Messages API response may mix prose, tool calls and thinking, each in its own content block typed `text`, `tool_use` or `thinking`. If the connection drops while a tool call or thinking passage is incomplete, that incomplete piece is unrecoverable. The place to pick up again is the most recent text block. This holds for ordinary streams; with strict tools or structured outputs, the partial output is discarded entirely and the request repeated.